**Switching clouds doesn't change the refusal retry's release stage**

Whether an application reaches Claude through Microsoft Foundry, Claude Platform on AWS, Amazon Bedrock, Amazon Bedrock (bedrock-runtime), the Claude API, or Claude Models on Google Cloud in its Google managed or Anthropic managed form, SDK-side retries of refusals carry the same label: beta. None of these seven platforms offers them at another status. The feature is the client-side refusal fallback middleware of the Claude SDKs.